**Strict versus default settings for a BrowseComp run**

Someone running BrowseComp through the Claude Cookbook agentic search harness on the Messages API has two options for configuration. Keeping the harness's own values works well as a default. Reproducing Claude's published score strictly takes more care, because the run has to use the same effort tier (how hard Claude is told to work) and the same server-side compaction trigger as the reported result. Both values are found in the Claude model card for the model under test.